**The 2.5GB heap threshold in Claude Code**

2.5GB of heap memory is the level at which Claude Code flags a session's memory use. Going above that amount triggers a notice, and falling back under it makes the notice go away. If you see this alert come and go as a session's memory rises and falls, you are looking at the critical memory usage warning.